**`drop_block_probe.py --json`: shareable after one check**

`drop_block_probe.py --json` produces a report on replayed captures that is free of message content. What it does hold is request ids, statuses, entries, headers, digests, token counts and file names. Sharing is fine on one condition: first search the report for any part of your API key or token. The probe is a first-party Claude API tool for preserved thinking, the check under which models such as Claude Fable 5.2 drop or reject `thinking` blocks after earlier content is edited.